# Troubleshooting: a managed plugin's hook doesn't run in Claude Desktop on 3P

**Symptom.** Claude Code managed settings set `allowManagedHooksOnly` to `true`, which stops users' hooks, and turn on a company plugin in `enabledPlugins`. The plugin's hook never runs.

**Reproduce it.** Use an account that has never loaded the plugin, sign in on a device, and send a first message in a new task and in a new Code session. The hook should run in each one.

**Cause 1: no `extraKnownMarketplaces` entry.** Listing the marketplace in Claude Desktop's `allowedPluginMarketplaces` doesn't cover this case, since Claude Code disregards Claude Desktop's delivered copy of any plugin named in `enabledPlugins`. Add the entry. The clone that Claude Code then makes tracks a branch or tag, not the commit you pinned for Claude Desktop.

**Cause 2: the marketplace is refused.** This happens when `userPluginMarketplacesEnabled` is `false`, or when the managed settings already have a `strictKnownMarketplaces` list. Copy the marketplace's `source` object from `extraKnownMarketplaces` into `strictKnownMarketplaces` in the same file. Your list takes the place of the one that Claude Desktop supplies.

**Cause 3: the clone failed.** The session carries on without the plugin and its hooks, and nothing in the conversation reports it. A first message delayed by about two minutes matches a git server that never answers. `CLAUDE_CODE_SYNC_PLUGIN_INSTALL_TIMEOUT_MS` can shorten that wait. Move the hook under the managed settings' `hooks` key if it has to run despite a failed clone, or if users must not be able to change it.

**Cause 4: Code sessions aren't reading the device's file.** Sessions that get server-managed settings or a Claude apps gateway's `code` settings ignore it by default, so users' hooks also keep running there. Add the keys to those settings and leave their `parentSettingsBehavior` as it is. Those settings also apply to Claude Code outside Claude Desktop, such as in the terminal.